**Q: My MCP tool takes zero arguments, it just returns the current status. I've been using `{ "type": "object" }` as the input schema. Is that wrong?**

It's valid, but it isn't the recommended form. The Model Context Protocol (MCP) specification version 2026-07-28 gives two valid `inputSchema` values for a tool without parameters. The one you have, `{ "type": "object" }`, accepts any object, including one that carries properties. The recommended schema is stricter and explicitly accepts only empty objects:

```json
{
  "name": "get_status",
  "inputSchema": { "type": "object", "additionalProperties": false }
}
```

Whichever you choose, `inputSchema` MUST be a valid JSON Schema object, so `null` is not a way to express "no parameters."